Twelve months is the longest that prioritized Claude API capacity was committed for, with 6, 3 and 1 month as the other durations. The same agreement is tied to a specific model version, for instance Claude Opus 4.6, in addition to per-minute amounts of input and output tokens. Such an agreement is called a Priority Tier commitment. It belongs to service tiers, a legacy feature, and is unavailable for new purchase. Organizations that need guaranteed capacity are directed to contact Anthropic's sales team.